**IP allowlist and the organization APIs**

Two organization APIs fall under the IP allowlist, the beta feature that accepts covered requests only from trusted IP ranges: the Admin API and the Compliance API. This is true for Claude Platform organizations and for Claude Enterprise organizations. One condition applies in both cases: the call is made with a key that covers only that organization.